The `research-start` skill in the legal-clinic plugin (Anthropic's claude-for-legal repository) scripts what Claude should say when a research tool returns few or no results. Claude reports "The search returned [N] results from [tool]. Coverage appears thin for [rule]." It then offers four options: (1) broaden the search query, (2) try a different research tool, (3) search the web, with results tagged `[web search — verify]` and checked against a primary source before anyone relies on them, or (4) stop and flag the gap for the supervisor. Whether to accept lower-confidence sources is the supervising attorney's decision.